Earlier thinking blocks stay in context on Claude Haiku 5.5: the blocks from every previous assistant turn are kept, and they count as input tokens. Claude Haiku 4.5 retained only those from the latest turn. Multi-turn conversations on Claude Haiku 5.5 therefore grow by more than the roughly 30 percent that its newer tokenizer accounts for. To remove older blocks from context, use thinking block clearing.